**We want Claude Managed Agents sessions to run on our own Kubernetes cluster, lots of them in parallel. Is there something ready-made, or do we build it ourselves?**

Ready-made pieces exist. The `sandboxes/` directory of the anthropics/anthropic-cli repository holds what you need to run self-hosted sandboxes for Claude Managed Agents (CMA) for many sessions at once, with one isolated sandbox for every session.

It has three parts: a dispatcher, which assigns sessions to sandboxes; the container image that each sandbox runs; and a Helm chart that deploys both on a Kubernetes cluster. Every session becomes its own gVisor pod, and those pods are managed by the Agent Sandbox controller from kubernetes-sigs (`github.com/kubernetes-sigs/agent-sandbox`). The parts sit in the `dispatcher/`, `image/` and `kubernetes/` subdirectories.